**Q: I avoid Claude Code's built-in `claude-api` skill because loading it eats a couple hundred thousand tokens of context. Is it still that heavy?**

Your number describes older versions. Loading the built-in `claude-api` skill used to cost about 200k+ tokens of context, and Claude Code 2.1.234 (August 17, 2026) cut that to about 25k tokens. The saving came from loading the skill's reference docs on demand rather than with the skill itself. Both figures are approximate, and the 25k figure is the cost of loading the skill. If you still see the larger cost, run `claude --version` and check whether the install is older than 2.1.234.